# A conversation about Legacy ZDR and a first bucket

*Two administrators on Claude Platform discuss Enterprise Frontier Safeguards (EFS, beta). Their organization has Legacy Zero Data Retention (ZDR) and is adopting customer-owned storage, which keeps a workspace's Sealed Safety Data in a bucket in their own cloud account.*

**Priya:** I heard that Sealed Safety Data might land in Anthropic-managed storage while a bucket change is pending. Does that apply to our existing ZDR workspace?

**Tomas:** That workspace is the exception on Claude Platform. When an existing Legacy ZDR workspace gets its first bucket, Anthropic retains no more of its data than on Legacy ZDR until the change takes effect.

**Priya:** What might callers notice in the meantime?

**Tomas:** Messages API requests to the workspace can come back as a 503 with the code `storage_not_ready`. They should try again in a minute.

**Priya:** Suppose we start fresh. Would a new workspace end up on Legacy ZDR?

**Tomas:** Not if the Admin API Create Workspace request carries the `inference_data_privacy` settings of an attach request. It arrives with the bucket attached and uses EFS despite our Legacy ZDR. The attach still needs time to take effect, and the exception I described is for existing workspaces.

**Priya:** Our provisioning tool is written in Go.

**Tomas:** Then the field is `InferenceDataPrivacy`, as in C#. Java and PHP write `inferenceDataPrivacy`.

**Priya:** And if Anthropic approved only specific workspaces?

**Tomas:** A new one isn't covered, so the request can fail with `grant_required` and no workspace is created. With Legacy ZDR, we contact our Anthropic account team. Organizations without it create the workspace with no bucket, have the account team get it approved, and attach the bucket last.